**Q: If I share a skill in Claude, can the recipients change it? And when I fix something, do I have to resend it to everyone?**

Neither happens. On Team and Enterprise plans, shared skills are view-only: recipients can enable and use the skill, but they can't edit its contents. You don't need to resend anything after a fix either, because recipients automatically get your updated version the next time they use the skill.

Access stays in your hands as the creator. You can remove someone's access at any time, and it is removed automatically if that person leaves the organization.